# Render sites in Claude Code mods

A Claude Code mod is a plugin whose JavaScript hooks can draw in the interface. Every place where it can draw is a render site, and Claude Code fires the `ui.render` event just before drawing one. The mod's hook for that event returns what should appear there.

A hook selects its site with a matcher, which is a filter passed as the second argument to `on`. The matcher `{ component: 'Pane' }`, for example, limits a hook to panes. The event object `e` then describes the job: `e.component` is the site's name, `e.surface` identifies the app doing the drawing, and `e.props` carries the data that belongs to that site. When the site is a pane, `e.requestId` holds the `id` that the pane was opened with.

Three sites hold nothing until a mod supplies content: `Pane`, `AbovePrompt` (the band over the prompt), and `BesidePrompt` (the space next to the prompt). A mod can also add a row of its own to the transcript.

Other sites already carry Claude Code's drawing, and a mod can alter them:

| Site | What Claude Code draws there |
| :- | :- |
| `UserMessage`, `AssistantMessage` | A transcript message |
| `ToolUse` | A tool call's row |
| `ToolResult` | The result of a tool call |
| `ToolGroup` | A collapsed group of calls |
| `CommandOutput` | The row that a command printed |
| `AgentRow` | A subagent's or teammate's row in the agent panel |
| `Spinner` | The line that animates while Claude works |
| `ToolProgress` | A running tool's live progress line |
| `TurnDuration` | The line that closes a turn |
| `InfoNotice` | Status lines under the logo |
| `SessionMode` | The footer's mode labels |
| `PromptHint` | The hint line under the prompt |

`AskUserQuestion`, the dialog in which Claude asks the user a question, is a site too, although a hook can't replace it.